**If Claude writes a script in one bash tool call, will the file still exist when it tries to run it in a later call? I'm worried that each call starts from scratch.**

The file will be there. With the bash tool (`bash_20250124`, accepted by all current Claude models), your application keeps one bash session alive across tool calls, so state carries from one command to the next. That persistence is what lets Claude chain commands into a multistep task. Asked to install the requests library, write a script that fetches a joke from an API, and run it, Claude can make three calls:

1. `pip install requests`
2. `cat > fetch_joke.py << 'EOF'`, followed by the script text and a closing `EOF` (a heredoc that writes the file)
3. `python fetch_joke.py`

The third command finds `fetch_joke.py` because the second created it in the same session. The API itself is stateless, so keeping that session alive is your application's job.